# Glossary: terms around async tools in the Claude Messages API

Async tools let a tool call keep working while the conversation goes on. The application first sends a *running result* for the call and afterwards a *late result*, and Claude can wait through the *wait tool*. The entries below cover neighboring terms.

**Create request.** The request that opens a message thread. No other request on the thread can send `tools`, so the wait tool has to be declared here.

**Continue request.** Any request on a thread after the first. Since it can't send `tools`, a forgotten wait tool is fixed by replaying the conversation in a new create request that declares it. That changes `tools`, so on some models you leave the `thinking` blocks out.

**`thread_not_found`.** The code of a 404 error that a continue request can get when it sends a result. A thread that worked a moment ago can produce it. Certain threads take no late results, and this error is the only sign of that, so handle it on every late result that you send.

**Block with no result.** A `server_tool_use` or `mcp_tool_use` block whose `id` no later block in the same response has as `tool_use_id`. The API runs that call when your next request arrives.

**Unfinished work.** A server tool call, an MCP connector call, or a run of Claude's code that hasn't completed. While one exists, the `user` message can hold only `tool_result` blocks. The user's text waits for a response that leaves none unfinished.

**`caller`.** A field on a `tool_use` block in programmatic tool calling. When it names code execution, Claude's code made the call, which can't be async and gets a final result. A late result for some other call may travel in that message.